Hiring agencies and growing in-house teams both failed to give high-spending mobile game studios the creative diversity they needed, according to an Anthropic case study. Such studios put hundreds of thousands to millions of dollars monthly into acquiring users through Meta, AppLovin, Unity and Google, and require dozens of playable ads (interactive mini-game ads) per month before knowing which concepts deserve scaled spend. Studios in this position are the customers of Sett.